Elena looks after the review rules for an infrastructure repository. She edits them in a pull request, and the status turns into a complaint about the rules themselves. Collecting more sign-offs from teammates seems like the obvious move, but it isn't what the status asks for.

Claude Approvals follows a policy file, `.claude/approvals.yml`, and two titles on the **Claude Approvals** check point at such a file: **This change breaks a policy file** and **Default branch policy file cannot be used**. Both mean that the policy needs a fix and that this is what keeps Approvals from passing.

Elena's title is the first one, so she fixes the policy file that her change broke. A developer who sees either title and doesn't know the maintainer can check who last changed the file on the default branch.